**Q: I want my Zoom Meeting SDK recording on Windows to capture gallery view rather than the active speaker. That's a method on the recording controller, isn't it?**

No, the view is switched through the UI controller. Get the `IMeetingUIController` from `GetUIController()` on the meeting service, and call `SwitchToVideoWall()` before you start the recording. `SwitchToActiveSpeaker()` on the same controller switches to active speaker view. This code comes from the Zoom plugin's local-recording guide in Anthropic's knowledge-work-plugins repository, where `g_meetingService` is the meeting service:

```cpp
void switchToGalleryView() {
    IMeetingUIController* uiController = g_meetingService->GetUIController();
    if (uiController) {
        SDKError err = uiController->SwitchToVideoWall();
        if (err != SDKERR_SUCCESS) {
            std::cerr << "Failed to switch to gallery view" << std::endl;
        }
    }
}
```